A developer building a Zoom Team Chat bot, and nothing else, whose app needs the `imchat:bot` scope has an OAuth option that the Zoom plugin's guide (anthropics/knowledge-work-plugins) calls "Simpler than S2S OAuth", meaning Server-to-Server OAuth. The token request carries the grant type `client_credentials`. This option, restricted to Team Chat bots, is Zoom's Client Authorization flow, also labeled the Chatbot flow.